A plugin that lands inline on request 2 and a user-invoked reset that starts a fresh conversation both turn up when searching a Claude API harness for changes to already-sent history, yet the first is an accident and the second is intended. Telling them apart is part of a preserved-thinking audit, which looks for edits that invalidate earlier `thinking` blocks. Alongside the deliberate-or-accidental label, the auditor writes down where in the code the edit happens, which traffic class carries it, and the API's name for the cause, called the `pattern`.